The last line needs rewriting when a streaming Claude agent moves from Python to TypeScript. Both SDKs loop over the beta tool runner to get one stream per turn, but the step that follows the loop has a different form in each. A Python program ends with a method call, `print(runner.until_done())`. Its TypeScript counterpart applies `await` directly to the runner object and ends with `console.log(await runner)`.